**The `MODEL` constant in "Tool search with embeddings"**

`MODEL` is the Python constant that names the Claude model in the Claude Cookbook recipe "Tool search with embeddings", which shows how to scale Claude applications to thousands of tools. It is defined during setup, right after the environment variables are loaded and before the client is created:

```python
MODEL = "claude-sonnet-5-5"
```

The recipe keeps the model ID in a constant for easy updates.